# Troubleshooting: an error from Approve Spend Limit Increase Request

**Applies to:** the Claude Admin API endpoint `POST /v1/organizations/spend_limit_increase_requests/{spend_limit_increase_request_id}/approve`, which approves a member's pending request for a higher spend limit.

**Symptom:** The call does not come back with HTTP 200.

**Find the code first.** An error code specific to this endpoint is located in the response body at `error.details.error_code`. Print the status and that nested field together:

```bash
curl -s -o response.json -w '%{http_code}\n' \
    https://api.anthropic.com/v1/organizations/spend_limit_increase_requests/$SPEND_LIMIT_INCREASE_REQUEST_ID/approve \
    -H 'Content-Type: application/json' \
    -H 'anthropic-version: 2026-10-21' \
    -H "Authorization: Bearer $ANTHROPIC_API_KEY" \
    -d '{"amount": "50000", "period": "monthly"}'
jq -r '.error.details.error_code' response.json
```

**If the value is `sandbox_egress_restricted`:** you have received the single endpoint-specific code that the approve call defines. Its HTTP status is 403.

**If you see anything else:** the failure may be one of the general HTTP errors, which any Claude API method can return. Error handling for this endpoint therefore needs a fallback branch alongside the branch for the named code.

**Compare your request with a well-formed one.** The command above uses these headers:

| Header | Value |
|---|---|
| `Authorization` | `Bearer $ANTHROPIC_API_KEY` |
| `Content-Type` | `application/json` |
| `anthropic-version` | `2026-10-21` |

Of these, `anthropic-version` is optional. Note the double quotes around the `Authorization` header in the shell, which let the variable holding the key expand. Also confirm that the ID in the path belongs to a request that is still pending, since the endpoint's job is to approve pending requests.